# Review Checklist for a Skill Generated by data-context-extractor

A reviewer can compare a generated data-analyst skill with the fictional ShopCo example that Anthropic publishes for the `data-context-extractor` skill in the `data` plugin of anthropics/knowledge-work-plugins. That example says it demonstrates eight elements, which serve as the checks below.

1. **Complete frontmatter with a triggering description.** ShopCo's `name` is `shopco-data-analyst`. Its `description` mentions the company and Snowflake, says what context is provided, and numbers its "Use when" triggers: revenue and order metrics, customer behavior and retention, and product performance.
2. **Dialect-specific SQL notes.**
3. **Clear entity disambiguation.**
4. **A terminology glossary.**
5. **Standard filters as copy-paste SQL.**
6. **Metric definitions with formulas.** Every key metric in the example has a definition, a SQL formula, a Source field and caveats, and the entry for GMV (Gross Merchandise Value) adds a time grain. The caveats warn that GMV contains orders that may later be cancelled or returned, and that returns arriving after an order change net revenue.
7. **Navigation to reference files.** The main `SKILL.md` includes a Knowledge Base Navigation table with the columns Domain, Reference File and Use For. It leads to one file per domain: `references/orders.md`, `references/customers.md` and `references/products.md`.
8. **Real, runnable query examples.**

The domain files have their own model in `references/orders.md`. For its `FCT_ORDERS` table, that file records the location, a description that states the grain (what one row represents, here one order), the primary key, the update frequency and the partition column. It then gives a table with Column, Type, Description and Notes, the relationships (a join to `DIM_CUSTOMERS` on `customer_id`, and parent of `FCT_ORDER_ITEMS` via `order_id`), and sample queries.